A newly hired privacy program manager needs to brief her general counsel on a proposed data project and wants to know what a triage report will contain.

The use-case-triage skill of the privacy-legal plugin, in Anthropic's claude-for-legal repository, gives Claude a fixed output template. It opens with a one-sentence bottom line and restates the activity as understood. Next comes the classification: PROCEED, PIA REQUIRED, DPIA MANDATORY or STOP. A PIA is a Privacy Impact Assessment, and a DPIA is the data protection impact assessment that GDPR can mandate. Three status lines follow:

```
**House trigger met?** [Yes / No]
**GDPR mandatory DPIA trigger?** [Yes — [trigger] / No / N/A (GDPR not in footprint)]
**Privacy policy conflict?** [None / Yes — [specific conflict]]
```

The house trigger is the team's own configured criterion for a PIA. The GDPR line reads N/A when GDPR is outside the configured regulatory footprint.